# An asset-comps run, file by file

This timeline follows the files that the asset-comps skill, from Anthropic's anthropics/life-sciences repository, reads and writes. They are called waypoints, they hold the skill's resumable state, and they live in `<workdir>/waypoints/`.

**Startup.** The skill tells Claude to read the waypoint files before continuing.

**Phase 1, enumeration.** All competitors found go into `enumeration.json`. The loop-control file, `progress.json`, is written after this phase, as it is after every phase or revision.

**Phase 2, research.** Findings accumulate in `findings.json`, which is written and updated during this phase. It has six top-level parts: `researched_on`, `subject_asset`, `landscape`, `competitors`, `coverage` and `anomaly_flags`. The `researched_on` value is a date in YYYY-MM-DD form, or the first and last day if enumeration and research took several. The subject asset, meaning the drug that competitors are compared with, gets efficacy and safety entries shaped the same way as a competitor's.

**Phase 3, synthesis.** The final output is `competitive_map.md`. The file `references/03-synthesis.md` specifies its Markdown structure.

**Completion.** `progress.json` takes its finished form and names the output file:

```json
{
  "complete": true,
  "output_file": "competitive_map.md",
  "current_phase": "synthesis",
  "iteration_notes": "[the notes so far, with this phase's added]"
}
```